**Could I override an MCP tool's description or add a timeout in `configs`?**

No, the accepted fields are few. In Claude Managed Agents (beta), an `mcp_toolset` entry supports a `default_config` object and a `configs` array, both applied to the tools that the MCP (Model Context Protocol) server exposes. Each `configs` entry accepts only `name`, `enabled` and `permission_policy`. The `name` is the bare tool name as the server reports it:

```json
{
  "type": "mcp_toolset",
  "mcp_server_name": "github",
  "default_config": { "enabled": false },
  "configs": [{ "name": "add_issue_comment", "enabled": true }]
}
```

Here the tool is written as `add_issue_comment`, with the server name `github` appearing only in `mcp_server_name`.